**Making sure data reaches an end customer's own bucket**

Failed requests, or data that never arrives in the customer's bucket, can result from sending Messages API traffic through the wrong Google Cloud project. The risk concerns end customers who hold their own key and bucket under Enterprise Frontier Safeguards (EFS), in beta on Claude Models on Google Cloud (Google managed). A suitable project has no EFS bucket set and is not used for EFS by another organization, and the project where the platform saved its bucket is excluded. The platform's account team sets up these request-sending projects when asked.